Six steps take Claude from an original Word file to a checked copy with tracked changes. The work opens with a markdown representation of the document, followed by identifying the needed changes and grouping them. Claude then reads the documentation and unpacks the file, implements the changes in batches, and packs the document again. A final verification closes the process. This is the redlining workflow of the docx skill, which appears as a real-world example in Anthropic's article on how to create Skills.